**Q: I've heard that srt's network-only mode on macOS cares which Node version I run. Is that true? And where do temp files go?**

It's true for Node's `fetch`. With `default: "allow"`, the macOS-only mode that restricts just the network and indirect routes to it, Anthropic Sandbox Runtime (`srt`) sets `NODE_USE_ENV_PROXY=1` so that `fetch` uses the proxy. That needs Node 22.21 or later, or 24.5 or later. An older Node's `fetch` ignores the proxy and fails.

As for temporary files, commands in this mode get a `TMPDIR` of their own under `/private/tmp`. They may create Unix sockets there, and `tmux` starts a server there.